A customer service agent facing a complex inquiry can receive AI assistance in real time, have documentation searched automatically so that relevant information appears, see suggested replies drawn from the customer's context and history, and get recommended actions to take. Anthropic's case study lists these as the agent-facing features of Amazon Q in Connect, the assistant that Amazon Connect powers with Claude.